**Q: Apart from messaging, I think Bird's Claude plugin also has tools for account-side things like compliance and billing. Does it, and what are they called?**

It does. The tools listed for the Bird plugin in the Claude marketplace include four for compliance:

```
compliance_identities_list
compliance_requirements
compliance_submissions_create
compliance_submissions_resupply
```

Two cover billing plans, and one covers API keys:

```
billing_plans_get
billing_plans_list
api_keys_create
```

Although `api_keys_create` is among the tools, connecting the plugin itself needs no pasted key: you sign in with Bird, and Claude gets only the permissions you already hold. Bird says these tools, like the rest, are generated from its live API.